**Q: So annoying: I leave Claude Code running, go make coffee, and return to find it stuck on a question for me. Can it just move on?**

It can, with the `askUserQuestionTimeout` setting. By default the value is `"never"`, so an `AskUserQuestion` dialog, the prompt where Claude asks you to pick options, waits until you answer. Set a timeout and an unanswered dialog continues automatically after that much idle time:

```json
{
  "askUserQuestionTimeout": "5m"
}
```

The accepted strings are `"60s"`, `"5m"`, `"10m"`, and `"never"`. When the dialog auto-continues, Claude Code submits whatever options you had already selected. The setting is meant for times when you step away and want Claude to proceed without you, and it belongs in user or managed settings.